A developer building a chat-ops bot in Go wants a command that prints teammates from the company's Anthropic organization. She has seen the Python version, which passes `limit=10` directly, and can't work out what the second argument should be in Go or how to write the number.

For Claude Platform's Admin API, which manages the organization, the Go SDK takes a parameter struct. The type names follow the pattern of `anthropic.BetaOrganizationUserListParams`, the one used for listing members. Its `Limit` field is set through the `anthropic.Int` helper, as in `anthropic.Int(10)`.

```go
params := anthropic.BetaOrganizationUserListParams{Limit: anthropic.Int(10)}
users := client.Beta.Organization.Users.ListAutoPaging(ctx, params)
```

The bot then loops with `users.Next()`, reads each member with `users.Current()`, and checks `users.Err()` at the end. These calls exist in SDK releases from August 26, 2026 on.